An engineer inheriting a Helm-based MCP tunnel on Claude Platform (research preview) may not know which setup flow produced it. The cluster could hold the hand-made pair `mcp-tunnel-token` and `mcp-tunnel-cert`, or the single release-named Secret that the setup component makes under programmatic access. At teardown, one delete command names all three and removes whichever apply (Claude Enterprise has its own removal steps):

```bash
kubectl -n mcp-tunnel delete secret mcp-tunnel mcp-tunnel-token mcp-tunnel-cert --ignore-not-found
```